`ANTHROPIC_WORKSPACE_ID` is a Claude Code environment variable that holds a workspace ID for workload identity federation. Set it when your federation rule is scoped to more than one workspace. In that situation the variable tells the token exchange which of those workspaces to target. Like other Claude Code variables, it can be set in your shell or under the `env` key of a `settings.json` file.